So that an advisor's first meeting with a prospect begins with the basics already covered, whatever the prospect has shared can be sorted beforehand into a summary, a handoff for an analyst and a what-to-expect memo. Among the eight skills in Anthropic's Claude for Financial Advisors plugin, the one that prepares these three pieces is Prospect intake.